**The "Continue deployment workflow" command**

"Continue deployment workflow" is a template Claude Code slash command in the advanced-workflows reference of the command-development skill, which ships in Anthropic's plugin-dev plugin. It shows how a command reads saved workflow state. The command declares the Read and Write tools, pulls in the state file with an `@` file reference, and parses that file's YAML frontmatter to determine the next step.

```markdown
---
description: Continue deployment workflow
allowed-tools: Read, Write
---

Reading workflow state from .claude/plugin-name-workflow.local.md...

Current stage: @.claude/plugin-name-workflow.local.md

[Parse YAML frontmatter to determine next step]

Next action based on state: [determined action]
```